# In-process or split-pane: choosing a display mode for Claude Code teammates

Claude Code agent teams (experimental, enabled with `CLAUDE_CODE_EXPERIMENTAL_AGENT_TEAMS=1`) run each teammate either in-process, reached through the agent panel, or in its own split pane. The mode changes how a teammate's subagent definition and the lead session's flags are applied.

| Item | In-process teammate | Split-pane teammate |
| :- | :- | :- |
| Definition body | Added after the default system prompt | Used instead of the default system prompt |
| `mcpServers` | Ignored; servers load from project and user settings | Applied under that field's rules, which also cover a session started with `--agent` |
| `autoCompactWindow` | Applied under that field's rules (Claude Code v2.1.296 or later) | Ignored |
| `--disallowedTools`, `--tools` | Apply through the lead's live rules | Teammate starts with the lead's command-line deny rules and tool list (v2.1.309 or later) |
| `--allowedTools` | Applies | Not passed on |

**Choose in-process** when the role depends on the definition's `effort`, which Claude Code applies to in-process teammates under the frontmatter effort rules, or on `autoCompactWindow`. It also fits when the teammate should follow the lead's allow and deny rules as they currently stand, or when the body is a short supplement that assumes the default prompt.

**Choose split-pane** when the definition declares its own MCP servers and the teammate needs them, or when the body is meant to be the whole system prompt.

Consider where you will be looking, too. You answer each teammate permission prompt in the place it shows up, which is either the lead session or a split-pane teammate's own pane.